**Dashboard tools in the JupiterOne connector for Claude**

The JupiterOne connector lists building dashboards among the things it lets Claude users do in natural language. It provides five dashboard tools:

- `create-dashboard`
- `create-dashboard-widget`
- `update-dashboard`
- `get-dashboards`
- `get-dashboard-details`

JupiterOne itself is described in its Claude marketplace listing as an agentic risk management platform that maps assets into a queryable graph.